**"Agentic transformation" with Claude Code: humans still involved, right?**

Yes. "Agentic transformation" is a heading on Anthropic's code modernization page for Claude Code, and the description under it says humans are kept in the loop. Anthropic names two activities there. Claude Code performs dependency mapping, working out which parts of a codebase rely on which others. It also helps with incremental refactoring strategies, meaning plans for restructuring code in steps. In Anthropic's account, both happen with people remaining part of the process.